**The smallest restart isn't the gentlest**

Only the proxy's settings changed, reasons a developer at a wedding-venue booking company, so only the proxy container should be touched. Her Claude Enterprise MCP tunnel runs on Docker Compose, with a proxy (`mcp-proxy`) and a tunnel client (`tunnel-client`).

Restarting the proxy alone can cut calls that are still open. The supported order stops the tunnel client first, so that it takes no new requests and gives open calls up to 60 seconds to end, and then creates both containers again together. From the install's deployment directory:

```bash
docker compose stop tunnel-client &&
  docker compose up -d --force-recreate mcp-proxy tunnel-client &&
  sleep 5 && docker compose logs mcp-proxy
```

The output should show `mcp-proxy listening`. The host takes no new requests until the open calls end and the new tunnel client connects, unless the no-gap procedure is used.